**`support_contacts_enabled` and `support_contact_always_include_admins_owners`**

`support_contacts_enabled` is a Boolean in the Claude Compliance API response of `GET /v1/compliance/organizations/{organization_id}/settings`. It reports whether designated members can contact Anthropic's support team when the AI support agent cannot help, and its admin label is "Message the Anthropic team". The companion Boolean `support_contact_always_include_admins_owners` ("Always include admins and owners") reports whether admins and owners are automatically included among the members who can do so.